"We're figuring out how to surface the most relevant context from large, multi-account databases without sacrificing response quality or speed," CEO Ilia Pankratov said in an Anthropic case study. He was describing work then under way on knowledge retrieval architectures, as the Instagram messaging product AI Agent scales to millions of conversations and thousands of concurrent accounts. His company's other stated plan was video: generating short-form Reels from the conversation that already yields a carousel post. Both efforts were on the roadmap of ChatPlace.